**Q: I'm new to the Anthropic Ruby SDK. I keep asking Claude to "reply in JSON" and then picking the data out by hand. Is there a proper way to get a fixed shape back?**

Yes, the feature is called structured outputs. It constrains Claude's response to follow a specific JSON schema, which makes structured data easier to extract. In the Ruby SDK you define the expected format with the `output_config` parameter, for example by pointing it at a class that inherits from `Anthropic::BaseModel`:

```ruby
class FamousNumber < Anthropic::BaseModel
  required :value, Float
end

message = anthropic.messages.create(
  model: "claude-sonnet-5-6",
  max_tokens: 1024,
  messages: [{role: "user", content: "give me a famous number"}],
  output_config: {format: FamousNumber}
)
```

The class describes the fields you expect, and `output_config` attaches that description to the request.